Consider an Anthropic federation rule that matches `azp` while the Azure workload's decoded Microsoft Entra token has no such claim and holds the client ID under `appid`. Every Claude API Workload Identity Federation exchange against that rule fails, since a rule cannot be satisfied by a claim the token does not carry. This layout belongs to v1.0 tokens, whose federation settings differ from those for v2.0. You can confirm the version by checking whether the `ver` claim is `1.0`.